**Any diagnostic switch for fallback credit before I start bisecting fields?**

*Senior dev, short on patience. I'd rather have the Claude API name the problem than remove fields one by one.*

There's a way to get the reason. Fallback credit (beta, header `fallback-credit-2026-07-01`) lets you retry a refused request on another model using the refusal's token. In a test, send that token with `mode: "best_effort"` and read `reason` in the response.

Budget for it, since the test request is billed. `mode` isn't a dry run. Pair it with a comparison of both request bodies and both `anthropic-beta` headers, and remember that the token is valid for only 5 minutes.